To find out which conformance check tests a given MUST in a Model Context Protocol (MCP) proposal, or why that requirement has no check, a reader opens a YAML file in the MCP conformance repository. Every normative requirement from the proposal's Specification section is paired there with either the check exercising it or a written reason for leaving it out. This document is called the traceability file, its name follows the pattern `sep-NNNN.yaml`, and it was introduced by SEP-2484, a Process SEP created 2026-03-27 and now Final.